One translator at a localization agency handles three times the usual volume and keeps reaching her monthly Claude cap. The operations developer wants to raise her allowance from a script and, while there, adjust the default for her whole group.

Only the first half is possible through the Spend Limits API. `POST /v1/organizations/spend_limits` sets a per-user override, meaning a limit for one member that applies in place of the inherited default. The endpoint accepts `scope.type: "user"` and nothing else, so the scope looks like `{"type": "user", "user_id": "user_01AbCdEfGh"}`. Defaults at the seat-tier, group, and organization level are configured in claude.ai settings, which is where the group change has to be made.

The request needs an Enterprise Admin API key carrying `write:spend_limits`. The API serves Claude Enterprise organizations and is not available to Claude Console organizations.